A failed publish, or missing publishing tools, does not halt the overnight plant report. Claude instead offers the page in the conversation, adds the placement line "save it over yesterday's", and states "The dashboard was not updated: [reason]." When the publish works, the run closes on the dashboard line and its URL. These are the two possible endings defined by the `morning-plant-pulse` skill of the Claude for Manufacturing plugin.